**Q: GLBA, HIPAA, FERPA and COPPA each get specific handling in policy-monitor. What happens with narrower sector rules?**

They are handled by a catch-all entry. In the privacy-legal plugin of Anthropic's claude-for-legal repository, the policy-monitor skill's table of sectoral notices has a row for "VPPA / CPNI / DPPA / other sectoral". When the config's `## Regulatory footprint` section lists one of these regimes, the sweep diffs practice against that regime's specific notice or consent regime. What it flags is any processing activity that the regime restricts but that the configured notice doesn't reflect. Unlike the GLBA, HIPAA, FERPA and COPPA rows, this one gives no regulatory citation.